**Why does Anthropic think lawyers need to pay attention to AI right now in particular?**

The foreword of Anthropic's guide "Claude for the legal industry" argues that the legal profession has reached an inflection point because two trends coincide. Legal work is getting more demanding in three ways: matters are more complex, clients expect faster turnaround, and hiring is harder than it used to be. Over the same period, the foreword says, AI has matured from a curiosity into a practical tool that can help with all three pressures. Anthropic concludes that firms and legal departments that adopt AI thoughtfully now "will be better positioned for what comes next."